**Can I see when our list of invite domains changed?**

*New admin here. Somebody edited the domains we allow invites for, and I'd like to see the old list. Does the API keep that?*

Yes, Anthropic's Compliance API records it. Call `GET /v1/compliance/activities`, find the `ClaudeOrganizationSettingsUpdated` activity, and look in its `updates` array for an entry whose `type` is `allowed_invite_domains`. The list before the change is in `previous_value`, and the list after it is in `current_value`. Each field is optional and holds either an array of strings or null.

```json
{
  "type": "allowed_invite_domains",
  "current_value": ["example.com", "example.org"],
  "previous_value": ["example.com"]
}
```

Comparing the two arrays shows which domains were added or removed. In the entry above, `example.org` was added.